# Setup checklist: getting Claude's approval on pull requests from `claude[bot]`

Where the policy allows it, Claude Approvals lets Claude post an approving review on a GitHub pull request. Pull requests that `claude[bot]` opened need one more piece: a second GitHub App, called the Claude Approvals GitHub App. Until it is in place, the **Claude Approvals** check on those pull requests can pass with the title **Passed; no approval from Claude**, and a person has to supply any approval that GitHub requires.

- [ ] **Install the app.** An owner of the GitHub organization installs it on the repository from https://github.com/apps/claude-approvals/installations/new.
- [ ] **Link the app.** An Owner or Claude Ship admin who also owns the GitHub organization links it to the Claude organization at https://claude.ai/settings/claude-approvals/github/finish. If they can't link it, contact Anthropic support at https://support.claude.com.
- [ ] **Rerun the check.** On an open pull request that `claude[bot]` opened, someone with write access posts a new comment with `@claude approvals rerun` alone on the first line. Classifiers can run again and are billed.
- [ ] **Leave the required check's source alone.** The Claude GitHub App still reports the **Claude Approvals** check, so that setting stays as it is.

If **Passed; no approval from Claude** remains after these steps, consider other causes. A rule in the policy may say `claude: comments`, or a changed file may have no rule. A changed symlink, submodule pointer, or `.gitattributes` file can also produce that title.